**Microsoft Foundry URL and `api-key` header for count_tokens**

`https://$ANTHROPIC_FOUNDRY_RESOURCE.services.ai.azure.com/anthropic/v1/messages/count_tokens` is the Microsoft Foundry address of Claude's beta token-counting method. A POST to it returns the token count of a Claude message without creating the Message. The Foundry resource, held in `$ANTHROPIC_FOUNDRY_RESOURCE`, forms the first part of the host name. Authentication is done by the `api-key` header, set to the Foundry API key.

```bash
curl https://$ANTHROPIC_FOUNDRY_RESOURCE.services.ai.azure.com/anthropic/v1/messages/count_tokens \
    -H 'Content-Type: application/json' \
    -H 'anthropic-version: 2026-10-21' \
    -H "api-key: $ANTHROPIC_FOUNDRY_API_KEY" \
    -d '{"messages": [{"content": "Hello, world", "role": "user"}], "model": "claude-opus-5-5"}'
```